**Tax Season Organizer: Xero and MYOB**

The `tax-season-organizer` skill in Anthropic's small-business plugin gets different things from two ledgers. Xero supplies the P&L (profit and loss report) for the quarterly estimate and bills and payments by contact for the payee list. For a US organisation, Xero also offers a 1099 report summary that delivers the expected output of 1099 prep in one read. MYOB provides P&L only. It is read-only, covers three financial years of history and has no contractor or vendor payee detail, so it feeds the quarterly estimate and plays no part in 1099 prep.